**Getting a feedback report to Anthropic from behind an LLM gateway**

Running `/feedback` in Claude Code may produce a saved file rather than a submitted report when you work through your organization's LLM gateway. Sending a report requires an Anthropic credential, and a session combining `ANTHROPIC_BASE_URL` with a gateway credential has none. This applies both to `ANTHROPIC_AUTH_TOKEN` and to any key whose format isn't that of an Anthropic API key. To get the report to Anthropic, attach the archive to a support request or pass it to your Anthropic account representative. Claude Code writes it under `~/.claude/feedback-bundles/`.